**Listing the connectors an organization has**

A support engineer, Ravi, keeps getting the same ticket: "Is our integration with tool X set up?" He answers from a pinned note that someone last edited in spring, and he wants a small status page fed by real data.

The Anthropic TypeScript SDK reads an organization's connectors through the beta namespace `client.beta.organization.connectors`. For the overview, `list({ ...params })` sends GET /v1/organizations/connectors and returns a `BetaConnectorsPageCursor`. For one row's details, `retrieve(connectorID, { ...params })` sends GET /v1/organizations/connectors/{connector_id} and returns a `BetaConnector`. Both are GET requests, which matches a page that only displays information.

```ts
const connectors = await client.beta.organization.connectors.list({ ...params });
const connector = await client.beta.organization.connectors.retrieve(connectorID, { ...params });
```

`client` is the SDK client, `connectorID` names one connector, and `params` holds each request's parameters.